**Q: Hi! I keep hunting for something like a one-time link in the Zoom Scheduler API, and also a way to create shares. Where do those two live?**

Both are POST operations, and each is the only operation under its tag in the Scheduler inventory of the partner-built Zoom plugin for Claude:

```
POST /scheduler/schedules/single_use_link
POST /scheduler/shares
```

The first is the single use link operation, with operation ID `single_use_link`. Its path begins with `/scheduler/schedules`, but it is filed under the scheduling links tag and not the schedules tag, which makes it easy to miss. The second creates shares; its operation ID is `create_shares` and it belongs to the shares tag. Both paths are relative to the base URL `https://api.zoom.us/v2`.